**Q: Our staging config has no backup models filled in, so the Claude fallback middleware gets an empty list there. Could that explain why retries happen only in production?**

That explains it. Client-side fallback, in beta on Claude Platform, has the SDK retry a refused request on the models you list. When the list is empty, the middleware is switched off, and refused requests in staging aren't retried at all.

Add at least one supported model, such as `claude-sonnet-5-6`, to the staging list. Should refusals still go unretried after that, confirm that the code calls the beta Messages method (such as `client.beta.messages.create`), since the middleware leaves calls outside the beta namespace alone.